Can a developer get a pre-send token estimate regardless of which Claude Platform API the application uses? No. An application that creates messages with the Messages API can have its prompts measured first, subject to the models that its platform supports. One that runs on Managed Agents cannot, because that product is marked "Not available" for the feature, which is named token counting.